# Validating MCP Tool Inputs with Zod

The mcp-builder skill in Anthropic's anthropics/skills repository includes a Node/TypeScript guide to building MCP servers. It covers v1 of the TypeScript SDK, `@modelcontextprotocol/sdk`, and is meant only for projects that already depend on v1; new servers should follow the v2 guide. In the v1 guide, the Zod library supplies runtime type validation for tool inputs.

A schema begins with `z.object({...})`, and each field chains validators that can carry their own error messages:

```typescript
const CreateUserSchema = z.object({
  name: z.string()
    .min(1, "Name is required")
    .max(100, "Name must not exceed 100 characters"),
  email: z.string()
    .email("Invalid email format"),
  age: z.number()
    .int("Age must be a whole number")
    .min(0, "Age cannot be negative")
    .max(150, "Age cannot be greater than 150")
}).strict();
```

The closing `.strict()` call forbids extra fields, so the input may contain only `name`, `email` and `age`.

Enumerated values start as an ordinary TypeScript enum, which is handed to `z.nativeEnum(...)`. A chained `.default(...)` sets the fallback value, and `.describe(...)` documents the field:

```typescript
enum ResponseFormat {
  MARKDOWN = "markdown",
  JSON = "json"
}

const SearchSchema = z.object({
  response_format: z.nativeEnum(ResponseFormat)
    .default(ResponseFormat.MARKDOWN)
    .describe("Output format")
});
```

Defaults also make numeric fields optional. For tools that list resources, the guide defines two paging inputs. `limit` is the maximum number of results to return, an integer from 1 to 100 that defaults to 20. `offset` is the number of results to skip, an integer of at least 0 that defaults to 0.

```typescript
const ListSchema = z.object({
  limit: z.number().int().min(1).max(100).default(20),
  offset: z.number().int().min(0).default(0)
});
```